# Troubleshooting: budgets and trace links for Managed Agents sessions in Rust

These entries cover Claude Managed Agents (beta) in the Anthropic Rust SDK. The methods sit under `client.beta()` and add their beta header themselves. Among the cloud platforms' clients, only `platforms::aws` and `platforms::google_cloud` have them.

**The spending cap is a hundredth of what I intended.**
The amount was probably written in dollars. `BetaMonetaryAmount` takes a string of cents, so `"500"` means $5 and `"2500"` means $25.00. Passing `"25"` gives a cap of 25 cents.

```rust
let cap = BetaMonetaryAmount::builder().amount("2500").currency(BetaCurrency::Usd).build();
```

**My session exists already and has no cap. How do I attach one?**
There is no way to do so: a budget can't be added once the session has been created. Put it in the `SessionCreateParams` of a new session by wrapping the amount in `BetaManagedAgentsBudget::limit`:

```rust
let params = SessionCreateParams::builder()
    .agent(&agent_id)
    .environment_id(&environment_id)
    .build()
    .budget(BetaManagedAgentsBudget::limit(cap));
let session = client.beta().sessions().create(params).await?;
```

**I don't know which ID belongs in the trace URL.**
The URL takes the session's ID, not the agent's or the environment's. The value returned by `client.beta().sessions().create(params).await?` carries it as `session.id`.

**The trace link names the wrong workspace.**
A session's trace is at `https://platform.claude.com/workspaces/default/agents/sessions/{session_id}`. The `default` segment is correct only when the API key belongs to the Default workspace. For a key from any other workspace, swap that segment for the workspace ID:

```rust
println!(
    "Trace: https://platform.claude.com/workspaces/{}/agents/sessions/{}",
    workspace_id, session.id
);
```

Here `workspace_id` is a string your application supplies, holding either `default` or the ID of the key's workspace.